Nightly crop reports for a farm-management service stop generating, and the Java logs show HTTP 402. The developer looks for a billing exception to catch, but the Claude API Java SDK has no class for that status.

A 402 is a `billing_error`, meaning an issue with billing or payment information. For any status without a class of its own, catch `AnthropicServiceException` from `com.anthropic.errors` and compare its `statusCode()`.

```java
try {
    // Claude API call
} catch (AnthropicServiceException e) {
    if (e.statusCode() == 402) {
        // check payment details
    }
}
```

Two other accessors need unwrapping: `errorCode()` and `type()` each return an `Optional`. Only some errors carry an error code, so handle an error without one by its type or HTTP status. `AnthropicServiceException` also catches error events in a stream, whose status is the stream's 200 or is missing.